# Troubleshooting: Claude apps gateway sign-in doesn't start in the Claude Code VS Code extension

These entries apply when your organization runs a Claude apps gateway, its own gateway for providing Claude, and you are trying to sign in to it from the chat panel of the Claude Code extension for VS Code.

### Check the requirements first

Gateway sign-in from the chat panel needs Claude Code v2.1.316 or later. It also works only after the gateway URL is set on your computer.

### Symptom: the chat panel shows a conversation and no sign-in screen

Go to the prompt box at the bottom of the panel and type `/`. Select **Sign in to Cloud gateway** from the entries that appear.

### Symptom: typing `/` doesn't list **Sign in to Cloud gateway**

Select **Switch account** instead, which opens the sign-in screen.

### Symptom: the sign-in screen sends you to the terminal

The message on the screen ends with this text:

```text
managed by your organization and must be completed in the terminal.
```

Updating the VS Code extension is the first thing to try. The message may remain after the update, or you may prefer to keep your current version. In either case, finish the sign-in from a terminal:

1. Install the Claude Code CLI, the command-line version of Claude Code.
2. Click **Run `claude` in terminal**.
3. In the terminal session that opens, run:

```text
/login
```

The extension and the Claude Code CLI share one saved login.